Describing one adverse event fully means answering a set of questions. What did the participant call it, and what is the medical term? When did it start and stop? How severe was it on CTCAE (Common Terminology Criteria for Adverse Events) Grades 1-5, and did it meet serious adverse event criteria? Was it Not Related, Unlikely, Possible, Probable or Definite in relation to the intervention? What action was taken with the intervention, what treatment was given, and was it resolved, resolved with sequelae, ongoing or fatal? Anthropic's clinical-trial-protocol skill lists these items in protocol subsection 8.3.5.